Getting translations that reflect a brand's unique context, inside the tool a person already works in, is the purpose that one Claude marketplace plugin states for itself. That plugin is LILT. Its listing claims that it places translation capabilities, which it calls high-quality and guaranteed, directly in the user's Claude instance, so the brand context arrives where the work is being done.